Eight fields are defined on `RepResult`, the record of a single repetition (rep) of an eval case in hillclimb state schema v2, used by the claude-api skill's reports. `scores`, a map from metric id to number, is the only one that is not optional. `rep` counts from 0 and falls back to the array index when omitted.

```ts
{
  rep?:        number,
  status?:     string,
  scores:      { [metric_id]: number },
  explanation?: { [metric_id]: string },
  model?:      string,
  perf?:       { [perf_field_id]: number },
  attachment?: string,
  transcript?: Turn[],
}
```